**When an Agent Skill's workflows grow too long**

A Skill that started with a few short procedures can end up holding long, intricate ones full of steps. At that point, an author of Agent Skills on Claude Platform should think about splitting them out. The Skill's instructions then direct Claude to whichever file matches the task in progress, for instance one for creating a document and another for editing. The technique is pushing workflows into separate files.